A municipal library consortium wants an agent that works for hours converting old reporting scripts into a maintained codebase. Its prototype runs on Claude Opus 5.5 through a cloud platform, and the developer wonders whether a newer model means rewriting the reasoning and tool settings.

Claude Opus 5.6 suits the job, since it is built for long-running agentic coding and knowledge work. Its model ID is `claude-opus-5-6`. The thinking, effort, and tool choice settings in the prototype can stay, because Claude Opus 5.6 accepts the same ones as Claude Opus 5.5. Because the consortium uses a cloud platform, the first step is checking that platform's model ID and setup. Other changes can still break existing code, and Claude can list them without editing anything:

```text
/claude-api list what breaks moving to claude-opus-5-6. Don’t edit code.
```